Sheets and Whiteboards are two Claude artifact templates in beta. Sheets produces spreadsheets that Claude builds with you, with formulas across tabs, and you and Claude edit in the same cells. Whiteboards provides a shared board for thinking through ideas with Claude and your team. Both templates are in beta on Pro, Max, Ultra, Team, and Enterprise plans. They are on by default on Team plans, and on Enterprise plans they are off until an owner turns them on.